`roles/claude.user` and `roles/claude.viewer` differ in whether their holder can send messages through Claude Models on Google Cloud (Anthropic managed). The first, displayed as Claude User, includes sending messages and counting tokens. The second, displayed as Claude Viewer, is read-only: it holds every `get` and `list` permission on workspace resources and nothing that creates or changes them. Among the predefined IAM roles, any identity that sends messages or counts tokens therefore needs `roles/claude.user` or the broader `roles/claude.admin`.